Discovering every URL on a site is one of the tasks that the Firecrawl plugin handles from inside Claude Code, using its map command:

```
/firecrawl:map
```

Searching the web and getting the results back in scraped form is a separate task, and Firecrawl assigns it to a different slash command:

```
/firecrawl:search
```